**Training conversation: prerequisites for data controls on Claude Models on Google Cloud (Anthropic managed)**

*A new cloud engineer and a mentor go over the offering in which Anthropic runs the Claude API behind a Google Cloud project.*

**Engineer:** Are zero data retention and customer-managed keys just switches in the Claude Console?

**Mentor:** No. Zero data retention, or ZDR, is available on request. Customer-managed encryption keys, or CMEK, begin with your Anthropic account representative turning the feature on for the organization. Only then do you create, add, verify, and attach a Google Cloud KMS key, doing the Console steps in the Claude Console.

**Engineer:** And HIPAA readiness?

**Mentor:** You can enable that in the Console yourself, under three conditions. The organization has active negotiated pricing with Anthropic, it has no ZDR arrangement, and you open the Console with `roles/claude.admin`.

**Engineer:** I've seen that role elsewhere.

**Mentor:** It's the only one of the three predefined IAM roles that allows usage, cost, and Safety Cases API (beta) calls.

**Engineer:** What if the organization already has ZDR?

**Mentor:** Set up a separate organization in another Google Cloud project and enable HIPAA readiness there. That second organization needs active negotiated pricing as well.

**Engineer:** Suppose pricing started this morning and I see no **HIPAA compliance** card.

**Mentor:** That can be normal, since the card may take a day or more after pricing takes effect. If it still hasn't appeared, or the organization misses a requirement, contact your account representative or the Anthropic sales team.

**Engineer:** Could I enable it as a trial?

**Mentor:** No. It's permanent, and an administrator can't turn it off.